The Claude apps gateway does not enforce that it is the only route to a model. A developer who holds their own credential can still call the provider directly. Closing that path is a network policy decision, for example blocking egress to `api.anthropic.com` except from the gateway. That block has a side effect: Claude Code's WebFetch domain safety check calls `api.anthropic.com` from each developer's machine, so it breaks. To disable the check, set this in the managed policy:

```yaml
skipWebFetchPreflight: true
```